An IT provider's assistant verifies customer backups, and the largest check takes about 50 minutes. Small checks report normally. The large one is always stopped at the half-hour mark and recorded as failed.

The developer copied two time limits from Anthropic's Python tutorial for async tools on the Claude Messages API. Both are the application's own choices:

```python
MAX_WAIT_SECONDS = 600
MAX_IDLE_SECONDS = 1800
```

The first caps a single wait and is passed as `max_wait_seconds` in the declaration of the `wait_20261101` tool. The second caps how long the loop waits after Claude ends its turn while a call is still running. If nothing finishes in that time, the loop ends and the cleanup stops the running work, which explains the symptom.

The limit after Claude ends its turn should be longer than the slowest tool takes. For a 50-minute check, a value such as `MAX_IDLE_SECONDS = 3600` satisfies that rule.